**Q: I've done webhook verification for other services. For Zoom, is it just an HMAC of the body alone compared to a header?**

The signed string holds more than the body. In the meeting dashboard example of the Zoom plugin for Claude (partner-built/zoom-plugin in anthropics/knowledge-work-plugins), it is `v0:`, the `x-zm-request-timestamp` header, a colon, and then `JSON.stringify` of the body. The HMAC-SHA256 hex digest, keyed with `ZOOM_WEBHOOK_SECRET`, gets a `v0=` prefix before it is compared to the `x-zm-signature` header.

```javascript
function verifyWebhook(req) {
  const signature = req.headers['x-zm-signature'];
  const timestamp = req.headers['x-zm-request-timestamp'];
  const payload = `v0:${timestamp}:${JSON.stringify(req.body)}`;
  const expected = `v0=${crypto
    .createHmac('sha256', process.env.ZOOM_WEBHOOK_SECRET)
    .update(payload)
    .digest('hex')}`;

  return signature === expected;
}
```

A mismatch gets HTTP 401 with the text "Invalid signature".